For tracking projects, Anthropic's Customer Support plugin from the knowledge-work-plugins GitHub repository includes one server, Atlassian (Jira/Confluence). It names two other options for teams that use something else, and these are Linear and Asana. Plugin files do not spell out any of these products when they describe a workflow. They name the category, project tracker, through a placeholder for the user's connected tool, which is written `~~project tracker`.